**We assumed Idira SWA federation to the Claude API is Kubernetes-only. Half our fleet is VMs. Are those out?**

No, your VMs are covered. Federation with Idira Secure Workload Access (SWA) works wherever the SWA Agent runs, which includes Kubernetes pods, virtual machines and bare-metal hosts.

The mechanism is the same in all three places. SWA issues the workload a JWT-SVID, a short-lived JSON Web Token carrying its SPIFFE ID. The workload then swaps that token for an Anthropic access token through Workload Identity Federation (WIF) and uses the result to call the Claude API. What changes between environments is setup detail, such as the agent's socket path and the default SPIFFE ID template.